**Probing `server/discover` with a fallback handshake**

A TypeScript Model Context Protocol (MCP) client can try `server/discover` first and keep the `2025-11-25` handshake as its fallback. This behavior has to be requested, because a `Client` built without the option uses the SDK's default mode, `'legacy'`. In TypeScript MCP SDK 2.0.0 or higher, the way to ask for it is the `"auto"` mode of `versionNegotiation`, passed in the constructor's second argument:

```typescript
new Client(
  { name: "mcp-client-typescript", version: "1.0.0" },
  { versionNegotiation: { mode: "auto" } },
);
```